A developer working on a greenhouse-monitoring product signs in at her terminal, runs Terraform, and finds that it isn't using the login she just completed. Months ago she added a line to her shell startup file that exports a key for an old experiment, and she has forgotten about it.

At a terminal, the Anthropic Terraform provider (beta) authenticates with the profile that `ant auth login` saves. A profile is a named configuration file that holds the login from the `ant` CLI. Two shell variables take priority over it: `ANTHROPIC_API_KEY` and `ANTHROPIC_AUTH_TOKEN`. Either one, when exported, overrides the login. Removing them with `unset` lets the provider use the profile:

```bash
unset ANTHROPIC_API_KEY
unset ANTHROPIC_AUTH_TOKEN
ant auth login
```

Clearing only one variable isn't enough if her shell exports both, because each overrides the login on its own.